In a warehouse-planning app, Sofia formats time for her Claude agents in several places. One message says "3m12s" and another says "10 minutes allowed", so the units never match.

The Claude Cookbook recipe "Multi-agent teams under latency pressure and budgets" (Python) renders the line in one function. `TeamClock` records `time.monotonic()` at start, and its `note()` method calls that renderer:

```python
import time

def clock_line(elapsed: float, budget: float | None = None) -> str:
    line = f"elapsed {round(elapsed)}s"
    if budget is not None:
        line += f" / {round(budget)}s"
    return f"[{line}]"

class TeamClock:
    def __init__(self, budget: float | None = None):
        self.start = time.monotonic()
        self.budget = budget

    @property
    def elapsed(self) -> float:
        return time.monotonic() - self.start

    def note(self) -> str:
        return clock_line(self.elapsed, self.budget)
```

The result is `[elapsed 192s]`, or `[elapsed 192s / 600s]` with a budget, which is shown and never enforced. Whole seconds keep both numbers in one unit, so the time left is one subtraction. The square brackets only set the line apart from the text before it.